**`blocked_domains` on Managed Agents web tools**

`blocked_domains` (`blockedDomains` in Java and PHP, `BlockedDomains` in C# and Go) is a list on the web search and web fetch tools in Claude Managed Agents (beta). It blocks the hosts you list and their subdomains, and no other host. The same content can still reach the agent from web archives, caches, mirrors or related domains you did not list. Do not rely on it for security. Use `allowed_domains` and name the hosts you trust.